A pharmacology lecturer is preparing a seminar on blood pressure medicines. She wants to compare the molecular properties of approved drugs and see whether their side effects follow a pattern.

Claude can do this chemical and molecular analysis with ToolUniverse's OpenFDA and ADMET-AI tools, once the ToolUniverse desktop extension is installed in the Claude Desktop App. ADMET-AI supplies drug property prediction models. The workflow queries FDA drug databases for approved medications, calculates molecular descriptors and properties, predicts pharmacokinetic profiles, analyzes structure-activity relationships and identifies potential drug repurposing opportunities. She names the tools directly in her request:

```
Using ToolUniverse's OpenFDA and ADMET-AI tools, analyze the molecular properties of FDA-approved drugs for hypertension, predict their ADMET profiles, and identify potential side effect patterns.
```